# Worked example: counting spans for a paged `anthropic.models.list` call

An application uses the Anthropic SDK with OpenTelemetry set up. Inside a span of its own, it lists models and reads three pages of results. The SDK has to retry the request for the second page twice. How many SDK spans does the trace gain?

**The span type.** Listing models is one of the SDK methods covered by the general `anthropic.<resources>.<method>` span, which every request-sending method emits unless it has a dedicated span definition. Here the name is `anthropic.models.list`, and a file upload would give `anthropic.files.upload`. The SDK emits the span with the kind `CLIENT` and no children. Its parent is the span current in the application when it calls the method, and without a current span it has no parent.

**The count.** There are three spans. The request for each later page of a list gets its own span, so three pages mean three spans. The retries add none, because a span covers its whole request, retries included.

**Where the retries show.** The second span has the integer attribute `http.request.resend_count` with the value `2`. That attribute counts how often the SDK resent the request for any reason, a retry being one. The first and third spans don't have it, since it is absent when nothing was resent.

**Other attributes.** Each span also has every attribute of the same-named API span for which the SDK has the value. The `url.query` attribute holds the query string, limited to query parameters that the endpoint defines, and is absent when there are none. In metadata-only mode it is also left out when the query has a sensitive parameter, such as `email`.